A hotel group's internal tools team has settled on Claude Opus 5.6 for summarizing restaurant and spa subleases. When the developer looks at Anthropic's cost estimate for legal summarization, the columns read Claude Opus 5.5 and Claude Haiku 5.5, and the chosen model has no figures of its own.

The Claude Opus 5.5 column serves as the guide. Claude Opus 5.6 and Claude Opus 5.5 have the same prices: $4.00 USD for every million input tokens and $20.00 USD for every million output tokens. The exception is token counts, which can differ between the two models, so an identical rate doesn't guarantee an identical bill.

The team can treat the Claude Opus 5.5 total of $556.00 USD, which covers 1,000 agreements of 300,000 characters each, as a rough reference. For a closer number, it can summarize several of its own subleases with `claude-opus-5-6` and apply those rates to the returned token counts.